An agent working through hundreds of independent items, or taking items one after another from a queue, piles up tool results that consume its context window. Summarizing the finished work and continuing from the summary lets the run keep going. The Claude Agent Python SDK does this automatically through SDK-based context compaction, enabled with the `compaction_control` parameter, and Claude Cookbook guidance from November 24, 2025 rates sequential processing and batch operations as ideal fits. That guidance adds that anyone using Opus 4.6 should prefer server-side compaction.